**I've been leaving `--fps60` off my QuickDesign Topaz upscales for short social clips because I figure it doubles the bill for nothing. Is that the right call?**

Yes, for most short-form social work. The `--fps60` flag applies a ×2 multiplier to the cost of `topaz-video-upscale`, QuickDesign's Topaz upscaling model. The QuickDesign skill says to use it only when downstream playback is genuinely 60fps, because most social platforms are 30fps and the bump is wasted there. For short-form social it calls the 60fps option rarely worth twice the cost and recommends staying at native 24/30fps unless the platform requires otherwise.